**A rejected prompt can remain on disk in Claude Code**

Text that Claude Code refused to process can still turn up in the session transcript, the prompt history and similar local files. Anyone hoping to stop a secret from being stored locally should therefore not count on a hook that rejects prompts at submission, which is the `UserPromptSubmit` event. Adding `"suppressOriginalPrompt": true` to the hook's output leaves the prompt out of the displayed block message, yet those files can contain it with or without that field.